Yuki works in a large legacy codebase and chose her session's model and reasoning setup with care. She suspected that the searches Claude delegated were not using those choices, so she took to doing the code searches in the main conversation.

Claude Code 2.1.198 (July 1, 2026) changed what delegated work inherits. The built-in Explore agent, which had been running on haiku, began inheriting the main session's model, capped at opus. In the same release, subagents (agents launched for delegated tasks) and context compaction began inheriting the session's extended thinking configuration, which the release credited with improving output quality on delegated tasks.

On 2.1.198, Yuki picks a model with `/model`, and Explore follows it up to the opus cap. Her extended thinking configuration carries over to subagents and to compaction as well.